**Q: We paste a long policy manual into every prompt. Would hiding it behind a lookup always save money safely?**

It can save money, but not always safely. On the Claude API, moving a large reference document behind a tool or skill lets the model fetch sections instead of receiving all of it each time. Skip this when each call needs most of the document rather than one part, or when your eval shows misses on cases that hinge on rules the model has to go looking for. In the August 2026 Claude Cookbook cost-optimization guide, a `read_manual` tool roughly matched an explicit cache breakpoint on cost, but Sonnet at medium effort scored 9/10 instead of 10/10, since it saw only the parts it thought to fetch.